**`tools/list` and authorization in MCP**

The `tools/list` response of a Model Context Protocol (MCP) server, which enumerates the tools a client can use, MAY depend on the authorization presented on the request. Under version 2026-07-28, a server can, for example, return only the tools that the caller's granted scopes permit. This is compatible with the rule that the tool set MUST NOT vary per connection, because MCP treats credentials as input supplied with each request and not as state belonging to the connection.